"Your own CA" is a certificate option for MCP tunnels in Claude Enterprise that divides the work between you and the tunnel stack. You create the certificate authority (CA), then an Owner or Primary Owner adds it in claude.ai. The CA key is in the deployment. Issuing and renewing the server certificate falls to the stack's setup component.